"Sessions start fine, but saving notes fails with a 400." That bug report lands on Mei's desk at a wedding-planning service, whose assistant should remember each couple's venue shortlist. She finds that a colleague appended a second beta header to a shared list that goes out with every request to the Claude API.

The notes live in a memory store, the beta Claude Managed Agents feature for information that outlasts a session. On the Claude API, a memory store call that carries both `managed-agents-2026-04-01` and `agent-memory-2026-07-22` is rejected with a 400 error.

The fix is a swap. Where code sets beta headers explicitly, memory store calls, such as `GET /v1/memory_stores/{memory_store_id}/memories`, should send `agent-memory-2026-07-22` in place of `managed-agents-2026-04-01`. Session endpoints keep `managed-agents-2026-04-01`, and that includes attaching a memory store to a session.